**Worked example: reading the balance lines on a Claude API invoice**

Suppose an organization overpaid Anthropic earlier and carries a $15.00 credit on its Claude API account. Its next invoice shows these illustrative figures:

| Line | Amount |
|---|---|
| Invoice total | $200.00 |
| Applied balance | -$15.00 |
| Amount due | $185.00 |

**Step 1: interpret "Applied balance."** This line records that a balance already on the account was automatically applied to the invoice, which lowers what is owed. The minus sign shows credit being used. It doesn't mark a new charge, and it isn't a discount.

**Step 2: trace where it came from.** An applied balance has one of two origins. The first is a credit held on the account, for example from a credit note or an overpayment, which is the case here. The second is an earlier invoice that totaled less than $0.50, the minimum amount Anthropic's billing system can charge, and so rolled into the current one.

**Step 3: confirm "Amount due."** This figure is the invoice total minus any applied balance. Taking the $15.00 credit off $200.00 leaves $185.00. That is the amount charged to the payment method, or the amount to send if the organization pays by bank transfer.

**A variation.** Imagine that the previous period's usage came to only $0.30. An invoice under $0.50 isn't charged on its own, so the organization may have received no invoice for that usage. The $0.30 rolls forward and shows up as an applied balance on the next invoice.